**Q: What does cognee-recall actually search?**

The cognee-recall component, part of the Cognee Memory plugin for Claude Code, searches Cognee memory to retrieve relevant context. Its marketplace description defines that memory as two things: the permanent knowledge graph, and the code graph of a repository that has been indexed. The permanent graph is where cognee-remember stores data, and the code graph is what cognee-code builds when it indexes a repository. Results from cognee-recall can be filtered by data category, and the three categories are user, project and agent.